# Decision guide: is the problem in Claude for Desktop, the MCP server or the weather API?

This guide covers the weather server from the Model Context Protocol (MCP) "Build an MCP server" tutorial, running in Claude for Desktop. The server's two tools, `get_alerts` and `get_forecast`, rely on the US National Weather Service (NWS) API. Start from what you see.

**You see "No active alerts for [STATE]".**
Nothing needs fixing. The state you asked about has no weather alerts at the moment, and the message is not an error. To get alerts back, try another state or repeat the question during severe weather.

**You see "Failed to retrieve grid point data".**
Three explanations are the usual ones, and each has a matching action:

| Likely cause | Action |
|---|---|
| The coordinates are outside the US | Verify that you are using US coordinates |
| You are being rate limited | Add a small delay between requests |
| The NWS API is having issues | Check the NWS API status page |

**Claude tries the tools and the calls fail silently.**
With no message to go on, begin by checking Claude's logs for errors. Claude for Desktop writes MCP-related log files to `~/Library/Logs/Claude` if you are on macOS and to `~/.config/Claude/logs/` if you are on Linux. After that, confirm that the server builds and runs without errors, and try restarting Claude for Desktop.

**None of these steps helped.**
Move on to the MCP debugging guide, which offers better debugging tools and more detailed guidance.